Before launch, an engineer on a chess-coaching app wants to confirm that none of its SPIRE-issued tokens live too long for the Claude API. She opens `server.conf`, sees a short value, and is ready to tick the box:

```text
default_jwt_svid_ttl = "5m"
```

That line covers only part of the check. It sets the default lifetime of a JWT-SVID, the signed token a workload presents for Workload Identity Federation, and 5 minutes is also SPIRE's built-in default. A registration entry, the record mapping a workload to its SPIFFE ID, can override it.

Anthropic's token-exchange endpoint rejects any identity token whose lifetime exceeds the federation issuer's configured maximum, which is 1 hour by default. She should review the entries of the workloads that call Claude as well, keeping the server default and every override at or below that maximum.